**Why older and newer Claude Enterprise roles start with different connector access**

A custom role created fresh in Claude Enterprise begins at "Needs approval" for each connector, and the admin sees this on the Connectors tab while creating it. Roles that already existed when connector permissions were enabled start more openly, so that nobody's access shifts at enablement. Tightening them is left to admins afterward. That open starting point comes from each such role receiving the "All connectors" grant set to "Always allow."